standard-plugin.md, an example in the plugin-structure skill of the plugin-dev toolkit, shows a well-structured production plugin for Claude Code. The plugin it presents has multiple components, namely commands, agents, skills and hooks. It also includes a complete manifest with metadata, a rich skill structure, and integration between the components. It is one of the skill's three complete examples.